**How an MCP server reports that a subscription quota is full**

If a client tries to create more event subscriptions than an MCP server permits, the server can say which quota was hit by setting `data.limit` to `"subscriptions"`, optionally adding the ceiling in `data.max`. The same shape serves any server-imposed limit or quota under SEP-3415, the MCP Events extension proposal created 2026-10-05. The error that carries these fields has code `-32025` and is named `ResourceExhausted`.